Before scheduling latency work on a podcast-editing agent, a tech lead searches the repository for anything that would limit uploads to new messages. The search finds nothing, so she files a ticket to build it. The agent's loop runs through an SDK tool runner against the Claude API.

Her search doesn't settle the question. The feature is message threads, in which calls after a conversation's first send only their new messages, and an SDK helper or tool runner can add the `thread` field itself. Threads may therefore be active with no trace in application code. The Message Threads documentation says which helpers do this.

The reliable check is a request as it was actually sent: capture one and look for `thread`. If it is present, the ticket's baseline already includes threads. If it is absent, the field's shape should come from the documentation instead of guesswork.